# Worked example: reading the identity in a decoded grant

A workload authorization grant is the JWT that Anthropic sends to an OAuth authorization server so that an agent in Claude Managed Agents can get an access token for an MCP server. The feature is in beta and available by request. Here are some of the claims from a decoded grant:

```json
{
  "iss": "https://identity.anthropic.com/issuers/iss_abcdefghijklmnopqrstuv",
  "sub": "wimse://identity.anthropic.com/issuers/iss_abcdefghijklmnopqrstuv/agent/agent_011CYm1BLqPXpQRk5khsSXrs",
  "tenant": "iss_abcdefghijklmnopqrstuv",
  "workspace": "wrkspc_01JwQvzr7rXLA5AGx3HKfFUJ",
  "agent_id": "agent_011CYm1BLqPXpQRk5khsSXrs",
  "platform": "managed_agents"
}
```

Anthropic sets every claim shown. Start with `iss`: it is the customer's issuer URL, where the customer is the organization that runs the agents. The ID that ends the URL, `iss_abcdefghijklmnopqrstuv`, is opaque. The `tenant` claim repeats that same ID without the rest of the URL.

Next comes `agent_id`, the ID of the agent making the call. There are two special cases: for an inline agent or an outcome evaluation, the claim holds the ID of the session's agent.

Those two values combine in `sub`, the identifier for the agent. In the example, the `tenant` value appears after `/issuers/` and the `agent_id` value appears after `/agent/`.

The remaining two claims describe where the call comes from. `workspace` holds the ID of the workspace in which the session runs, here `wrkspc_01JwQvzr7rXLA5AGx3HKfFUJ`, and `platform` has the value `managed_agents`.